**Moving our desktop bot off the Messages API**

*We've run Claude computer use in our own loop for a while. I'd like to port it to Claude Managed Agents next sprint. Any platform where that works?*

No. Claude Managed Agents doesn't offer the computer use tool, and switching clouds won't change that. The Messages API is the only API listed for computer use on every supported platform: the Claude API, Google Cloud (Anthropic managed and Google managed), Microsoft Foundry (hosted on Anthropic or Azure), Amazon Bedrock, Amazon Bedrock (bedrock-runtime) and Claude Platform on AWS.

If the goal is less loop code, look at the computer toolset class in the Python and TypeScript SDKs. It is in beta, targets `computer_toolset_20260801`, and runs the loop for you.